The most important decisions get human judgment even when people and AI agents share everything else about how they work. That sharing covers a single working space, a single set of artifacts, and a single roster of who does which job. This arrangement is how the Claude Academy course "Building Effective Human-Agent Teams" describes the structure of a human-agent team.